To hold down costs in a game-level design assistant, a developer lowered the output limit on each request. The main model's replies got shorter, yet the stronger model it consults kept producing guidance of the same length.

With the advisor tool (beta) on the Messages API, the top-level `max_tokens` applies only to the output of the executor, the model doing the task. It doesn't bound the advisor's tokens, which come from a separate sub-inference. To cap advisor output directly, set `max_tokens` on the advisor tool definition, the entry of type `advisor_20260301` in `tools`.

A task budget doesn't act as that cap either. The advisor's tokens don't draw from any task budget applied to the executor. In Managed Agents, where the advisor is set in the agent's `multiagent` block, there is no `max_tokens` option for the advisor.